A worker can be tied up for an hour on a self-hosted Claude Managed Agents server when a scheduled run pauses for someone to approve an action. Two precautions keep a scheduled deployment from stalling on a person: choose tools for the agent that require no approval, and state that no one is available to respond to questions. The place for that statement is the run's first message.